The settings screen of an internal meeting-summary tool lets admins type a Claude model name and see its throughput ceilings. One admin's entry comes back as a 404, and the developer wonders whether some usable models simply lack a limits record. On Claude Platform's Rate Limits API, that is not the explanation: any model the organization has access to matches its rate limit group. The organization endpoint `/v1/organizations/rate_limits` returns a 404 error when the string in the `model` query parameter matches no group.

The developer should therefore check the spelling and whether the organization can access that model. Calling `client.organization.rate_limits.list()` in Python without a filter helps, because each `model_group` entry's `models` field lists every model ID and alias counted against it. The screen can then show "no matching group" for the 404 instead of a crash.